**When re-authorizing a connector changes nothing**

Sushila Mehta's issue-tracker connector shows `session token rejected` in Claude Code's `/mcp` list, and its detail view reads `claude.ai rejected the session token`. She has authorized the connector on claude.ai twice, and the status hasn't moved.

She has been fixing the wrong credential. A connector is an MCP server added in claude.ai and has its own authorization there, but that authorization isn't what was refused. claude.ai rejected the token from her Claude Code login, so authorizing the connector again can't clear the state.

Two steps inside Claude Code fix it, in this order:

1. Run `/login` and sign in again.
2. Open `/mcp` and reconnect the connector.